**Q: I've written a fair amount of Zoom integration code with Rivet and would like something real to compare it against. Which repositories should I look at?**

For validating work with Rivet, Zoom's `@zoom/rivet` JavaScript package, the Rivet Reference Map points to four GitHub repositories. The map is a reference file of the rivet-sdk skill in the partner-built Zoom plugin for Claude, in anthropics/knowledge-work-plugins.

- The Rivet sample app is `zoom/rivet-javascript-sample`.
- The ISV starter sample is `zoom/isv-rivet-starter`.
- The Rivet server sample is `zoom/Rivet-Server-Sample`.
- The Rivet package source is `zoom/rivet-javascript`.

Three of them are samples, and the fourth holds the code of the package itself. Take care not to confuse `zoom/rivet-javascript` with `zoom/rivet-javascript-sample`, since the names differ only in the suffix.